Preparing for a board meeting, a chief financial officer sees that her optimistic case shows the highest profit but the lowest leverage. She asks whether the ordering is a mistake.

It is the expected result under the scenario hierarchy check in the 3-statement-model skill, which Anthropic publishes in the model-builder plugin of its financial-services repository. The check compares the Upside, Base and Downside cases, and the required order depends on the type of metric:

- Absolute metrics, namely net income, EBITDA and free cash flow (FCF): Upside > Base > Downside.
- Margins, namely gross margin (GM%), EBITDA% and net income margin (NI%): Upside > Base > Downside.
- Credit metrics for leverage: Upside < Base < Downside, the inverted order.

Her model passes on leverage. It would fail if the Upside case showed the highest leverage.